**Argo CD shop. Some steps in the Claude Enterprise MCP tunnel leak response only cover Helm and Docker Compose. Which do we use?**

Helm. An MCP tunnel install deployed with Argo CD follows the Helm instructions wherever Argo CD has no instructions of its own. Where a step does give instructions for your tool, use those. The same fallback covers installs deployed with `kubectl apply`, including Kustomize.

Keep the Helm conventions in mind when you borrow those steps. Unless a step says otherwise, the commands use `values.yaml` and the name `mcp-tunnel`, and an install with another install name puts that name in place of `mcp-tunnel` in each step and command.